Rules disputes in a board-game companion app are settled by `claude-opus-4-8` in the paid tier and `claude-opus-4-7` in the free tier. The developer maintains two separate allow-lists of models that may offer planning help, and suspects that one would do.

One list is enough. In the Claude API advisor tool (beta `advisor-tool-2026-03-01`), these two executors (the request's `model`) share the same 13 valid advisors (the tool's `model`):

- `claude-mythos-5-2`, `claude-mythos-5-1`, `claude-mythos-5`
- `claude-fable-5-2`, `claude-fable-5-1`, `claude-fable-5`
- `claude-opus-5-6`, `claude-opus-5-5`, `claude-opus-5`
- `claude-sonnet-5-6`, `claude-sonnet-5-5`
- `claude-opus-4-8`, `claude-opus-4-7`

Because both models appear on the list, each can advise itself and the other. Even `claude-opus-4-7` advising `claude-opus-4-8` is valid:

```json
{
  "model": "claude-opus-4-8",
  "tools": [
    {"type": "advisor_20260301", "name": "advisor", "model": "claude-opus-4-7"}
  ]
}
```

An advisor outside the list returns `400 invalid_request_error`.